**Our Admin API key has `read:org_audit` and `read:compliance_org_data`. Shouldn't that be enough for a read-only check of a plugin marketplace repo?**

It isn't. Neither `read:org_audit` nor `read:compliance_org_data` grants access to Validate Plugin Marketplace Repository, even though the call doesn't connect or store anything. The endpoint, `POST /v1/organizations/plugin_marketplaces/validate_repository` in the Plugins API for Claude Enterprise organizations, accepts an Admin API key that carries one of two scopes: `read:plugins` or `write:plugins`. Either one works on its own, so a key that only needs to run validations can use `read:plugins` without write access.